Giving an agent shell access, file tools and web tools all at once takes a single entry in Claude Managed Agents (beta). No per-tool enabling is needed, because inclusion of the toolset turns all of its tools on by default. The entry goes in the `tools` list at agent creation, and its type is `agent_toolset_20260401`, as this Python SDK example shows:

```python
agent = client.beta.agents.create(
    name="Coding Assistant",
    model="claude-opus-5-6",
    tools=[{"type": "agent_toolset_20260401"}],
)
```